**Splitting usage metrics by how sessions were started**

Yuki runs the observability dashboards for an engineering department and already collects Claude Code metrics through OpenTelemetry. Her manager asked for the numbers broken down by how each session was launched, and the metrics she receives have no such label.

Claude Code 2.1.152 (May 27, 2026) added the session entrypoint as an OpenTelemetry metric attribute named `app.entrypoint`. The attribute is opt-in, so updating alone does not add it to the metrics. Yuki needs this environment variable set where Claude Code runs:

```
OTEL_METRICS_INCLUDE_ENTRYPOINT=true
```

Once the variable is in place on version 2.1.152 or later, she can group her dashboard queries by `app.entrypoint`.